# Decision Guide: Choosing an Error Code for an MCP Implementation

Use these questions when code built on Model Context Protocol (MCP) specification 2026-07-28 has to put a numeric `code` in a JSON-RPC error response.

**Is it a general protocol failure?** Use the standard JSON-RPC 2.0 codes: `-32700`, or `-32600` to `-32603`.

**Does MCP itself define the condition?** Three codes have been assigned in this version:

| Code | Name |
| - | - |
| `-32020` | `HeaderMismatch` |
| `-32021` | `MissingRequiredClientCapability` |
| `-32022` | `UnsupportedProtocolVersion` |

Each one MUST be used only with its specified meaning.

**Can an unused number nearby, such as `-32050`, be taken?** No. JSON-RPC 2.0 sets aside `-32000` to `-32099` for implementation-defined server errors, and MCP divides that range in two. The upper part, `-32020` to `-32099`, belongs exclusively to the MCP specification, and implementations MUST NOT emit a code from it that the specification has not defined.

**What about `-32000` to `-32019`?** This part is legacy, holding codes that implementations allocated before the policy existed. New codes MUST NOT be allocated there, and new implementations SHOULD NOT use the sub-range at all. A receiver MUST NOT assume that these codes mean anything specific, with `-32002` as the only exception, so a peer could not rely on a meaning invented there.

**Is the error specific to the application?** For a purpose that MCP does not define, a new code SHOULD sit outside the whole JSON-RPC reserved range, `-32768` to `-32000`. All remaining integers are open for application-defined errors, so a value such as `4001` qualifies.